While labeling failures in the desk_agent eval from Anthropic's claude-cookbooks repository, a data annotator keeps meeting claims where someone other than the policyholder was driving, and he needs to know which exclusions apply.

Step 9.2 of the made-up Acme Insurance manual applies the Section 4 exclusion table, including each row's limits, and spells out several cases. EXCL-08 never applies to a family member living in the insured's household, meaning the same address as the named insured; it does apply to family living elsewhere and to people who are not family. A named excluded driver falls under EXCL-03 whatever their relationship or permission. EXCL-05 does not apply when endorsement END-CU-22 is on the policy. An exclusion that reaches the whole loss produces DENY. EXCL-04 and EXCL-10 work differently: they only remove or limit individual estimate lines during repricing in step 9.4.